`pluginSuggestionMarketplaces`, the managed Claude Code setting that names marketplaces whose plugins can be suggested for install, honors a name only under two conditions. First, the marketplace has to be registered on the machine. Second, the same managed settings have to declare the source it's registered from, either in the `extraKnownMarketplaces` entry for that name or in `strictKnownMarketplaces`. Both must be true at once. The official marketplace is exempt from the second condition, so its source declaration can be skipped.